`cache_creation_input_tokens`, `cache_read_input_tokens` and `input_tokens` are the usage counters that verify prompt caching in the Claude API Python SDK. All three live on `response.usage`. The first counts tokens written to the cache, billed at about 1.25x the normal cost. The second counts tokens served from the cache, billed at a reduced price that differs by model. The third counts uncached tokens, which are billed at full cost.

```python
usage = response.usage
print("written:", usage.cache_creation_input_tokens)
print("read:", usage.cache_read_input_tokens)
print("uncached:", usage.input_tokens)
```